**Decision guide: should you disable `check_jti` on a federation issuer?**

Workload Identity Federation for the Claude API treats identity tokens (JWTs) that carry a `jti` claim as single-use by default, and a repeat is refused with `jti_reused`. The check can be switched off through `check_jti` on a federation issuer, the resource that registers your identity provider with Anthropic. Work through these questions first.

**Does the workload request JWTs from the identity provider itself?** Then leave the check on. Mint a new JWT for every exchange and stop caching it. Inspect retry loops in particular, because they are the usual cause of reuse.

**Does the Anthropic SDK read the JWT from `ANTHROPIC_IDENTITY_TOKEN_FILE`?** Then the file has to contain an unused token before each refresh. An unrotated file fails the refresh, and a restarted process that offers a token it already exchanged fails too. Rotating well within the minted Anthropic token's lifetime keeps the file ahead.

**Do you know that lifetime?** It is the lesser of the federation rule's `token_lifetime_seconds` (default 3,600 seconds) and twice the JWT's remaining life, and it never drops below 60 seconds. The JWT-based cap exists so that the Anthropic token outlasts its upstream identity by only a small margin. For example, a rule set to 600 seconds and a JWT with 30 minutes left give a 600-second token, so the file must change well inside those ten minutes. A JWT with two minutes left shortens the token to 240 seconds.

**Is the token source unable to rotate that often?** This is the case in which disabling `check_jti` is available, as a last resort. The setting applies to the whole issuer, so every federation rule on it loses replay protection.